Before a link opens outside the Claude app on iPhone or Android, the user who tapped it is asked. On Android, that question is skipped for a site the user has chosen to remember, and such a site opens directly. This is how tapping works on a link card, the kind of card that Claude's mobile apps can show in an answer with a site's icon plus a title and text that Claude writes.